**I'm on a native build of Claude Code v2.1.230. The footer said `listening…` the whole time I held the key, then I got `Voice connection failed` on release. Could a server have been rejecting me?**

It's possible. Native builds from v2.1.229 through v2.1.231 didn't display `Voice stream error: WebSocket upgrade rejected with HTTP <status>`, the message that normally tells you a server refused the voice dictation connection. In those versions, Claude Code went on recording after a rejection, the hold-mode footer continued to read `listening…`, and `Voice connection failed` appeared only once you stopped recording. Since a rejection often comes from a stale sign-in or a proxy, running `/login` and checking for a VPN or proxy are worth trying alongside a network check.